**Getting Claude to check more, or to answer directly**

A user who wants Claude to search, read and check before replying can make that more likely, usually gaining a better answer at the price of a bigger context window. A user who prefers a direct reply can tilt Claude the other way. The control is the effort level, available in Cowork, Chat and Claude Code: raising it favors gathering context, and lowering it favors answering directly. Effort is only part of what decides this behavior.